Bug report from a bike-share station monitor: addresses that begin with `https://` load, while bare ones such as `example.com` pass the allowlist and then fail in the automation library.

The browser toolset in the Claude Python and TypeScript SDKs (beta) doesn't add a scheme. Claude can leave it out, and your driver's `navigate` method receives the URL as Claude wrote it. Anthropic's example URL policy, which isn't production grade, adds `https://` only for its own host check.

Repeat that same test in the code behind `navigate`, so the browser opens the URL the policy checked:

```python
import re

SCHEME_PREFIX = re.compile(r"[a-z][a-z0-9+.-]*:", re.IGNORECASE)

def with_scheme(url: str) -> str:
    return url if SCHEME_PREFIX.match(url) else f"https://{url}"
```

Handle `"back"`, `"forward"` and `"reload"` first, since `input.url` can hold those words. The TypeScript pattern is `/^[a-z][a-z0-9+.-]*:/i`.